**The `.catch` handler on a hook registration**

In a Claude Code mod, a `.catch` handler chained onto the registration that `on` returns lets a guarding `tool.call` hook refuse a command when the hook fails. Without it, a hook that throws or times out is skipped by Claude Code, and the command proceeds exactly as it would if the mod weren't there. This chained handler is a different thing from a `try`/`catch` block written inside the hook's own function body.